**Paranoid question on Managed Agents previews: might a late chunk arrive after the full message and corrupt what I've rendered?**

Not on the same connection. Claude Managed Agents guarantees two things for each previewed `event_id` on a single stream connection. It emits `event_start`, the event that announces a preview, at most once. And the buffered event, such as the complete `agent.message`, is the last thing that connection delivers for that `id`.

The accumulate-and-reconcile pattern depends on this. You create an empty buffer entry on `event_start`, append each `event_delta`, then discard the buffer and render the buffered message when it arrives. No second start will reset the entry, and no delta will trail the final message. The guarantee is per connection, so run one accumulator instance for each connection you open.